When Claude works with an AI legal agent on behalf of an in-house legal team, for instance by delegating multi-contract questions or comparisons, the agent-related tools available to it are `ask_chamelio_agent`, `follow_up_with_chamelio_agent` and `respond_to_agent_approval`. All three belong to the Chamelio connector on the Claude marketplace, and the agent they concern is the Chamelio agent.